**Why a Claude Code retry first says only `API error`**

During the first two attempts at a failed request, Claude Code usually doesn't say what went wrong: the spinner carries the generic label `API error`. It reveals the actual reason starting with attempt three, or on the last attempt when the retry count in `CLAUDE_CODE_MAX_RETRIES` permits fewer than three. A downed network and a reached plan usage limit are exceptions, because the label states those at once. The text that follows the label is the retry countdown, written `retrying in Ns · attempt x/y`.